A self-hosted Claude Managed Agents server in its default setup won't accept environment variable credentials, the kind where a sandbox sees a placeholder instead of the secret. These credentials depend on a proxy that sits between the sandboxes and the internet, and that proxy stays disabled until you turn it on. It is included in the release archive as the egress gateway, `cma-egress`.